**Q: Our team reaches Claude through Google Cloud, the Anthropic-managed setup, and I'd love to check a version of one of our skills from my terminal. Where do the project and workspace go, and what do I authenticate with?**

Both go into the URL, and a gcloud access token serves as the credential. For the beta Get Skill Version endpoint on Google Cloud (Anthropic managed), run:

```bash
curl https://claude.googleapis.com/v1/projects/$ANTHROPIC_GOOGLE_CLOUD_PROJECT/locations/global/workspaces/$ANTHROPIC_GOOGLE_CLOUD_WORKSPACE_ID/invoke/v1/skills/$SKILL_ID/versions/$VERSION \
    -H 'anthropic-version: 2026-10-21' \
    -H "Authorization: Bearer $(gcloud auth application-default print-access-token)"
```

The host is `claude.googleapis.com`, the location segment is `global`, and the usual `/v1/skills/$SKILL_ID/versions/$VERSION` path follows `/invoke`. The bearer token comes from `gcloud auth application-default print-access-token`, which the shell runs inline.